At a design agency, each new client gets a fresh Claude project, and an onboarding script labels it with the client's name right after it's created. Now and then the labeling step fails with `404`, yet running it by hand a little later succeeds.

The labeling step sets project tags through the Claude Admin API, a beta feature that uses the beta header `ce-project-tags-2026-10-09`. For a project created moments ago, a request can return `404` for a short time, and the remedy is to send it again. The SDK doesn't retry this error, so the script has to do the resending itself.

That retry should be narrow. It applies only when the project is brand new. Any other `404` for a project should not be retried: the API can't find that project, and the ID needs checking.